Before adding a tool for her after-school puzzle club, a teacher likes to know what comes with it and which outside service it talks to. Her students keep bringing in scrambled six-color toys, and she has found an add-on for Claude that offers to solve them.

The add-on is Cube Solver, and its page in the Claude marketplace lists two components under "What's included". The first is a connector named "Pagespool for Dikcube", which connects to api.pagespool.com. The second is a skill named cube-solver, intended for cases where someone has a mixed-up 3x3 puzzle cube and wants it solved. That list answers her question: adding the Cube Solver plugin brings one connector, whose stated address is api.pagespool.com, and one skill. With the plugin, Claude produces a sheet that shows each turn as a numbered picture with an arrow.